**`for event in stream:` covers one connection, not one turn**

`for event in stream:` iterates the server-sent events (SSE) of a single Claude Managed Agents stream opened with the Python SDK's `client.beta.sessions.events.stream`. That iteration can be cut short in two ways while the agent is still working: the stream fails, or it closes with no error at all. Either way the client opens the stream again and keeps doing so until it has read the status that ends the turn. That status is `session.status_terminated`, or `session.status_idle` whose `stop_reason.type` is not `"requires_action"`.